A hiking club's trail advisor should label each document that it uploads for Claude as either "permanent" or "valid until" some date. Trail descriptions never lapse, while closure notices do. The Go developer had planned a separate boolean column to tell the two apart.

The Files API response already makes the distinction. In the Claude API Go SDK, the metadata that `client.Files.Upload` returns has an `ExpiresAt` field of type `time.Time`. For a file with no expiry, the field holds the zero `time.Time`, which Go's `IsZero` method detects. With `meta` as the upload result:

```go
if meta.ExpiresAt.IsZero() {
    fmt.Println(meta.ID, "permanent")
} else {
    fmt.Println(meta.ID, "valid until", meta.ExpiresAt)
}
```

Use `client.Files` with no beta header (SDK 1.65.0 or later), since requests that send `files-api-2025-04-14` get the expiry back only when one was set. Reaching that time doesn't guarantee deletion.